**Q: Why would the agents in my Claude Code workflow fan-out start staggered, and can I turn that off?**

The stagger is deliberate and arrived in Claude Code 2.1.229. When a workflow fans out into sibling agents that share the same prompt prefix, Claude Code staggers them so that the later agents read the cached prefix instead of paying for it again.

To disable the behavior, set this environment variable to zero:

```bash
CLAUDE_CODE_WORKFLOW_PREFIX_STAGGER_MS=0
```

The staggering applies to same-prefix siblings, since a shared prefix is what later agents can read from the cache.